**`$.fs.list` in a Claude Code mod only shows the top level**

*I called `$.fs.list` on my source folder expecting every nested file. I got one level, and the folders have a modified time of 0. Bug?*

Both results are expected. In the Claude Code mods API, the `$` object passed to a mod's hooks, `$.fs.list(path)` doesn't recurse. It returns the entries of that single directory, each shaped as `{ name, kind, size, isLink, mtimeMs }`. To go deeper, call it again on each subdirectory you care about. The `mtimeMs` field is meaningful only for files, where it holds the modification time in milliseconds since the epoch. Any entry that isn't a file, folders included, reports `0`.